**Two teams, two keys, one budget**

If a platform team and a release team each hold their own Enterprise Admin API key, their plugin calls still compete for the same per-minute allowance, and heavy use by one can lead to `429` responses for the other. That follows from how the Claude Enterprise Plugins API counts rate limits: across every key in the organization. Other Admin API calls have their own limits, which are separate from the Plugins API limits.